`max_content_tokens` belongs to `web_fetch` alone among the web tools of Claude Managed Agents; `web_search` does not take it. It accepts a positive integer and caps the fetched text that enters the agent's context. Binary content, PDFs for example, is outside the cap. Console users set it in the agent's **Raw** view.

```json
{
  "type": "web_fetch",
  "name": "web_fetch",
  "enabled": true,
  "max_content_tokens": 50000
}
```

The entry goes in the `configs` array of `agent_toolset_20260401`.